`claude-opus-5-5-fast` is the Microsoft Foundry deployment to keep if you are migrating from Claude Opus 5.5 and want fast mode. On Foundry, the deployment sets the speed, taking the role that the `speed` request parameter has on the Messages API. For standard speed with Claude Opus 5.6, use a `claude-opus-5-6` deployment.